`/anthropic/v1/agents` is the collection path for agents in the beta Claude Managed Agents API for Amazon Bedrock. It serves two operations, and the HTTP method tells them apart: a `POST` to the path is Create Agent, while a `GET` to the same path is List Agents. Neither call takes an agent ID in the path.

```
POST /anthropic/v1/agents
GET /anthropic/v1/agents
```